# How to Troubleshoot a MultiVI Multiome Run

MultiVI is a deep generative model that analyzes RNA-seq and ATAC-seq measured in the same cells. The MultiVI reference in the scvi-tools skill of the bio-research plugin (anthropics/knowledge-work-plugins) lists five common problems, each with a cause and a solution. The steps below use its `analyze_multiome` pipeline function, whose parameters include `batch_key`, `n_top_genes` and `n_top_peaks`.

1. **Compare the number of cells in each modality.** Differing counts mean that some cells are missing from either the RNA or the ATAC data, and the solution is to use common cells only. `analyze_multiome` does this as its first step, intersecting the cell names and copying each subset:

   ```python
   common_cells = adata_rna.obs_names.intersection(adata_atac.obs_names)
   adata_rna = adata_rna[common_cells].copy()
   adata_atac = adata_atac[common_cells].copy()
   ```

2. **If a memory error appears, shrink the ATAC data.** The table blames a large ATAC matrix and recommends reducing the peak count and using sparse matrices.

3. **If training is unstable, look at the balance between modalities.** Imbalanced modalities are the listed cause, and normalizing feature counts is the listed fix.

4. **If the clusters are poor, add features.** Too few features is the cause given, so increase `n_top_genes` or the number of top peaks. Raising the peak count works against step 2, which lowers it.

5. **If batch dominates the result, check the batch argument.** Strong technical effects are responsible according to the table, and the fix is to make sure `batch_key` is set. In `analyze_multiome` this argument defaults to `None`.